A logistics company's Claude Code agent talks to a dozen internal HTTPS services, and the list grows each month. Daniel, on the platform team, started writing a wrapper tool per service so the agent would never hold a key. After the fourth wrapper he wants a single mechanism.

A TLS-terminating proxy provides it. Such a proxy decrypts the agent's HTTPS traffic, inspects or modifies it (for instance by injecting credentials), then encrypts it again and forwards it to the destination. For Claude Code and Agent SDK deployments, this is what is needed to change HTTPS traffic to arbitrary services when no custom tool sits in between. mitmproxy is one existing proxy of this kind.

The gain for Daniel is coverage of any HTTP-based service with no custom tools to write. The cost is added complexity in certificate management, since the agent must trust the proxy's CA certificate.